**`passed`, `matches_profile`, `exceeds_baseline`, `review`: how do these differ?**

All four are control `status` values in the Compliance API security posture response (`GET /v1/compliance/organizations/{organization_id}/security_posture`), and each describes how the control's current value relates to the recommended value from the standard profile, which every organization is rated under.

- `passed`: the current value meets the recommendation.
- `matches_profile`: the current value is equal to the recommendation.
- `exceeds_baseline`: the current value is stricter than the recommendation.
- `review`: the current value is looser than the recommendation.

Watch the names: `exceeds_baseline` signals a tighter setting, and `review` signals a more permissive one. The control's overall result is in the separate `rating` field, which follows from `status`.